Fabian Hedin, co-founder of Lovable, called Claude Opus 4.6 "an uplift in design quality" in Anthropic's February 9, 2026 article about customers who tested the model before launch. He also said the model is more autonomous, and he described that as core to Lovable's values. In his view, people should be creating things that matter rather than micromanaging AI.